The current Claude tokenizer was introduced with Claude Opus 4.7. With it, 1M tokens corresponds to roughly 555k words, or about 2.5M Unicode characters. Models that came before it fit about 750k words in 1M tokens. These approximations help translate a 1M-token context window, such as the one on Claude Mythos 5.1, into an amount of text.